# Sprint planning notes: a PHP admin panel and a Go command-line tool

**Item 1: which route to MCP?** Both projects talk to a Model Context Protocol (MCP) server that runs locally, and both read its prompts and resources. Priya asked whether the `mcp_servers` parameter of the beta MCP connector would be enough. It fits remote servers accessible by URL when only tools are needed, so it does not match here. The team chose the Anthropic SDK's client-side MCP helpers, which convert MCP types to Claude API types and are available in both PHP and Go.

**Item 2: scope.** Each project needs the four conversions that the helpers provide: tools for the tool runner, prompt messages in Claude API format, a resource as a content block, and a resource as an uploadable file object.

**Item 3: PHP panel (Marek).** The PHP helpers use `mcp/sdk`, the official MCP PHP SDK. One command installs the stack:

```bash
composer require "anthropic-ai/sdk" "guzzlehttp/guzzle:^7" "mcp/sdk"
```

Marek will feed `BetaMcp::tools($tools, $mcp)` into `$client->beta->messages->toolRunner()` and convert prompts with `BetaMcp::message($message)`. Resources go inline with `BetaMcp::resourceToContent($resource)` or get prepared for upload with `BetaMcp::resourceToFile($resource)`.

**Item 4: Go tool (Priya).** The Go helpers live in the SDK's `mcp` subpackage, which builds on the MCP Go SDK:

```bash
go get github.com/anthropics/anthropic-sdk-go/v2/mcp
```

Priya will pass the output of `mcp.NewBetaTools(tools, session)` to `client.Beta.Messages.NewToolRunner()`. Prompt messages go through `mcp.ToMessage(message)`, message content comes from `mcp.ResourceToBlock(resource)`, and uploads start from `mcp.ResourceToFile(resource)`.